Claude Meetings cost can land in several places in the legacy Claude Enterprise cost report. When Claude uses a member's connectors in a meeting, that usage counts as the member's own. Work done for the organization, with no user account behind it, is partly reported under `claude_code`, which includes work that predates the dedicated value's appearance in the organization's reports. The dedicated `product` value for organization-level work is `claude_meetings`, returned by `GET /v1/organizations/analytics/cost_report` (Claude Enterprise plan, `read:analytics` scope).